**Which Claude release pushed Mutiny to rebuild its product around agents?**

Claude Opus 4. Its arrival changed what Mutiny, which generates branded sales assets, decided to build: the company re-architected its whole creation experience, moving from constrained, task-specific AI to an agent-first platform. Nikhil Mathew, Mutiny's Co-founder and CTO, said: "We really saw an opportunity to re-architect the whole system and make this a very agent-first experience." He described the outcome this way: "The agent is now multimodal and has tool-based access to do research, build the brand, and design the entire experience."